`m.type` is the field to branch on when looping over `client.beta.memory_stores.memories.list` for a Claude Managed Agents memory store (public beta, text files that persist across sessions). An entry of type `"memory"` exposes `path`, `content_size_bytes` and `content_sha256`. Any other entry is a `"memory_prefix"`, a directory-like node with only `path`. Python SDK example:

```python
for m in client.beta.memory_stores.memories.list(store.id, path_prefix="/"):
    if m.type == "memory":
        print(f"{m.path}  ({m.content_size_bytes} bytes, sha={m.content_sha256[:8]})")
    else:  # "memory_prefix"
        print(f"{m.path}/")
```